`application` is the type of user profile that the Claude API creates when a `POST /v1/user_profiles` request has no `access_type`. A user profile is the record that lets Anthropic separate one end customer's requests from other traffic, and the `application` type is the one for end customers who use your product. This body, for example, sets only metadata and so yields an `application` user profile:

```json
{
  "metadata": {
    "plan": "pro"
  }
}
```